An on-call engineer for a banking chatbot on the Claude API wants her pager to fire the moment someone at Anthropic opens a customer message. She plans to wire it to the audit feed.

Access Transparency supplies the record, but on a slower clock. Its `anthropic_access` events (human views) and `cmek_preserve` events (content preserved beyond standard retention) are delivered to the Compliance API feed within 2 business days of the access or preservation they record. The feed should not be treated as a real-time alerting channel, so a scheduled review suits it better than a pager.

Two timestamps help her order events. `accessed_at` is when the access occurred, which might be up to 2 business days before the activity is visible. `created_at` is when Anthropic recorded the event, and it usually becomes visible shortly after that time.